**Why removing a tool from the listing is not enough**

In Claude Code, a running loop may still hold a tool pool from earlier, and a plugin's `tool.call` hook gets to answer before the permission check does. A registered tool dropped from the latest `tool.list` raise could therefore still be reached, so any call of it is refused regardless of the caller. Other calls by the model go through and stay on record until they are allowed or the person submits the next prompt. This is the work of the sec-default mod, on the events `tool.call`, `tool.run` and `prompt.submit`.